**Q: We use Claude Code through Amazon Bedrock. Does `claude plugin eval` need anything special to reach our provider?**

It needs the right shell. `claude plugin eval` tests a Claude Code plugin using the same authentication and model provider as your regular sessions, and every run inherits its provider variables from the shell where you launch the command. Start the suite from a shell that exports the same provider variables you use for normal Claude Code sessions on Amazon Bedrock, and each run picks them up from there. The rule is identical if your team runs Claude Code on Google Cloud's Agent Platform or on Microsoft Foundry. Before starting the suite, confirm that those variables are exported in the terminal you're using.